**So, funny thing: testers click our enrollment link, connect their organization, and then just sit on portal.anthropic.com. Did I misconfigure something?**

Nothing is misconfigured. The enrollment link opens Anthropic's Verification Portal, where an end customer links the user profile you created for them on Claude Platform to their own Anthropic organization. Once they do, the portal shows **Profile linked** and they remain there, able to view the programs available to their organization and apply for them. It doesn't send them back to your product.

Bringing them back is your interface's job. Next to the button that produces the link, add a line such as "Return here when you've finished in the Verification Portal." Anthropic also doesn't tell you that the profile was linked, so don't wait for a signal before showing that instruction.